The `k12-lesson-plan-creation` skill for Claude for Teachers sets rules for where sentence supports go, a support being a starter or fill-in frame that helps a student begin writing. Each one is placed on the specific task whose writing move is hardest, including the explain-why beside a math equation, and never as one bank copied across problems. K-2 students and multilingual learners get a support on every task that asks for composed sentences. A task that takes only a number, a single word or a drawing needs none.